A backend developer is designing a system in which some jobs demand hard technical reasoning and others only need a short summary. He wonders whether one model should do everything. Grafana Labs faced this choice with Grafana Assistant, its multi-agent assistant for observability data, and picked two main models: Claude Sonnet 3.7 and Claude Haiku 3. Anthropic's Grafana case study noted that the Sonnet model was soon to move to version 4. Maurice Rochau, Senior Product Manager at Grafana Labs, explained the split: "With Claude Sonnet 3.7, we tackle more technically complex tasks while Haiku 3 handles simpler summarization tasks." Grafana's team needed models that could handle the technical complexity of observability while remaining accessible across all skill levels.